**Why the visible text of Claude progress updates does not match the token count**

An engineer reconciling usage for a Claude Opus 5.5 agent on the Claude API adds up the status lines shown to users and finds far less text than `usage.output_tokens` suggests. The status lines come from progress updates (beta), the notes that Claude Opus 5.5 writes as `thinking` blocks between tool calls.

Part of the gap has a simple cause: the returned text is a summary. Claude writes a note, and the block's `thinking` field holds a condensed version, usually one or two sentences. The note is counted in `usage.output_tokens` at its full length, whatever the size of the summary. None of it is included in `thinking_tokens`, so that figure does not reveal the cost of updates either.

The full note is not lost. When the application returns the block in a later request, Claude receives the complete note rather than the summary.

Several other properties make the displayed text a poor basis for estimates:

- The summary's length is not something to depend on.
- A tool call has no more than 1 update ahead of it, and Claude Opus 5.5 may skip the update for any call, so counting tool calls does not give the number of updates.
- An update block may have empty text under any thinking `display` value, and the interface should render nothing for it.
- Updates occur whether or not interleaved thinking is in use, and a single response can hold both.

Summarization also affects content. If the agent must show exact text mid-turn, such as code, it needs a tool that sends the user a message.